**How would I even notice a gamed judge?**

*Our Claude app's eval uses a model as the grader. I've heard such judges can be "gamed", but nobody on my team is trying to cheat. Can that happen by accident?*

Yes. A change made while hill-climbing can happen to introduce a surface pattern that the judge rewards, and the score rises for that reason alone. On the scoreboard this looks exactly like a breakthrough.

The signal to watch for is proportion: a jump larger than the change could plausibly explain. Treat such a jump as suspicious first. Pull a handful of outputs, read them by hand, show them to whoever owns the goal, and confirm that the judge isn't responding to a superficial pattern before counting the round as good news.